Compliance and AI policy is a skill in Anthropic's Claude for Financial Advisors plugin. It highlights content that may warrant additional compliance review, based on criteria the user configures, and screens client-facing language against the SEC Marketing Rule to flag potential issues. The skill also helps firms document review activities within their existing governance and recordkeeping processes. It includes a self-guided AI-policy workflow that helps firms document their use of AI under SEC rules. Compliance determinations remain subject to human review and approval.